`direct.audiences`, inside the `agent_identity` section of the self-hosted Claude Managed Agents settings file, lists the receivers of agent identity tokens. A receiver is an MCP server or gateway that checks the token. Each `audience` names one receiver as an `https://` URL, and its `urls` are the URL prefixes of MCP servers that can receive a token for it.

```yaml
agent_identity:
  issuer: https://agents.example.com
  key_file: /run/cma-server/agent-identity/signing-key.pem
  direct:
    audiences:
      - audience: https://mcp-gateway.example.com
        urls:
          - https://mcp-gateway.example.com
```

The receiver's hostname also has to appear in `mcp.allowed_hostnames`.